Every instruction a brewer types into a batch-planning assistant ends up in the brew log on two separate rows. The developer checks the send code and confirms that each instruction went out only once.

The second row comes from how Claude Managed Agents reports progress on a `user.message`. One and the same event can appear on the session stream twice. The first appearance has `processed_at: null`, which means the message is queued behind earlier events. The second has an ISO 8601 timestamp in `processed_at`, which means the agent has processed it.

The log should keep one row per `event.id` and update its state on the second appearance. In TypeScript, where `onQueued` and `onProcessed` are the app's own functions:

```ts
if (event.type === 'user.message') {
  if (event.processed_at == null) onQueued(event.id)
  else onProcessed(event.id, event.processed_at)
}
```